**I keep `ANTHROPIC_API_KEY` exported. What's the right order for an admin sign-in?**

*Want to try the Claude Admin API's Workload Identity Federation endpoints by hand.*

Clear that variable before you make requests, since the Anthropic SDK and the `ant` CLI use the key and not the token while it is set. With the latest `ant` CLI, open a shell that you keep for administration, and use it for both the sign-in and the requests:

```bash
ant profile list
unset ANTHROPIC_API_KEY
ant auth login --profile admin --admin
export ANTHROPIC_AUTH_TOKEN=$(ant auth print-credentials \
  --profile admin --access-token)
```

In the profile list, an asterisk marks the active profile. Write it down, because the login makes `admin` active, in your other shells too, and you'll need to switch back. Within this shell, the SDK and CLI send the exported `org:admin` token on every call, whichever profile is active.